`thinking-binding-controls-2026-08-01` is a beta header with two uses on Claude Fable 5.2. First, it permits `prefix_mismatch_behavior: "drop_block"`, which discards thinking blocks invalidated by edits to earlier turns; that setting is a stopgap, as dropped blocks can raise output tokens. Second, when a conversation moves to a model that can't read Claude Fable 5.2's thinking blocks, the header makes `input_transformations` list each dropped block with `reason: "model_binding_mismatch"`.